A "turn," the unit that the web search tool's `max_uses` limit counts in the Claude Messages API, can cover more than one request. Two kinds of request continue a turn: one that resumes after `pause_turn`, and one whose last message holds only `tool_result` blocks. Searches from earlier requests in the turn are charged against the limit. The exception is searches that Claude ran from code execution through dynamic filtering, which do not carry over. Resuming with a resumption token (Resumable Messages, in beta) follows a per-request rule instead.